**First week with the Anthropic Python SDK. How do I write a cache warm-up call, and won't Claude try to answer my dummy message?**

It won't. The placeholder user message is read into the model but never answered, and it can be any string with non-whitespace content. Set `max_tokens=0` and mark the system prompt for caching:

```python
client = anthropic.Anthropic()

prewarm = client.messages.create(
    model="claude-opus-5-6",
    max_tokens=0,
    system=[
        {
            "type": "text",
            "text": "You are a patient tutor for database design...",
            "cache_control": {"type": "ephemeral"},
        }
    ],
    messages=[{"role": "user", "content": "warmup"}],
)
print(prewarm.stop_reason)  # "max_tokens"
print(prewarm.content)  # []
```

The call writes the prompt cache at the `cache_control` breakpoint and returns with no output. Your real system prompt must meet the minimum cacheable token count for your model and platform.